**Q: The launch-your-agent wrap-up mentioned a "generated interface" as a next step. What is that?**

In the `wrap-up` skill of anthropics/launch-your-agent, a generated interface is a page or small app that Claude Code builds for the founder in a follow-up session. The skill suggests it only when it suits how the founder will actually use their Claude Managed Agent, and it is shaped to the need. Three forms are named:

- graphical output, for results that want charts
- a results viewer that pulls outputs and verdicts via the Files/Sessions API
- a simple way to interact with the agent: kick off a run, steer it, and answer its confirmations